The Slop Test in the outreach-composer skill of Anthropic's Small Business plugin is a set of checks for patterns that make outreach copy read as machine-written. On drafts that have no real hook, it makes a claim about length and honesty: "An honest cold email at 40 words outperforms a fake-warm one at 120." It names a second benefit as well. Should the prospect ever compare notes, the honest cold version does not cost the business owner credibility.